**Q: My sense is that companies using Claude through the API mostly hand work off entirely, while everyday consumers work alongside it more. Is there data behind that?**

Yes. Anthropic's 2025 Economic Index, which analyzed over 3.5 million anonymized Claude conversations, found that 77% of business API usage showed automation patterns. Automation here means that a company handed a complete task to the AI rather than using it as a collaborative assistant. The comparable figure for consumer usage hovered around 50%. The 2026 State of AI Agents Report, which summarizes these findings, describes the business share as significantly higher than the consumer share: roughly three quarters of business API usage against about half of consumer usage.